**Getting exactly the Claude usage window you ask for**

Send timestamps that already sit on a boundary, and the reported period matches the request. Off-boundary values slide earlier at both ends: an hourly query from `2026-09-01T10:43:00Z` to `2026-09-01T15:43:00Z` yields 10:00 to 15:00 UTC, leaving out the usage after 15:00. The cause is that Claude Platform's beta Usage and Cost Analytics API rounds `starting_at` and `ending_at` down to the UTC bucket boundary chosen by `time_bucket_width` (`1h` here). Dropping the bucket doesn't avoid it, since the range is then rounded down to the hour.